**Two tools listed, one loaded**

In the Python example below, the request knows about both tools, yet `get_forecast` is not loaded into the model's context at the start.

```python
tools = [
    {"name": "get_weather", "description": "Get weather",
     "input_schema": {"type": "object", "properties": {"city": {"type": "string"}}}},
    {"name": "get_forecast", "description": "Get 5-day forecast",
     "input_schema": {"type": "object", "properties": {"city": {"type": "string"}}},
     "defer_loading": True},
]
```

It remains hidden until a `tool_addition` block on a system message surfaces it. Under mid-conversation tool changes, a Claude API beta that needs a beta header and a supported model (Claude Sonnet 5 is not one), the setting responsible is `"defer_loading": True`.